# Self-test: image inputs and availability of Claude's Messages API

Answer each question before reading the line beneath it.

**1. A teammate lists `base64` and `url` as the image source types for the Messages API. What is missing?**
The list lacks `file`. A source type is the `type` value inside an image block's `source` object, and there are three: `base64`, `url` and `file`.

**2. Which Claude Platform feature stands behind the `file` type?**
The Files API. A `file` source refers to an image that was uploaded through it.

**3. An upload form accepts JPEG, PNG, GIF, WebP and TIFF. Which of these match a supported media type?**
The first four. The Messages API supports `image/jpeg`, `image/png`, `image/gif` and `image/webp`. TIFF is not on that list.

**4. Is the Messages API limited to certain Claude models?**
No. It is available on every model. Platforms that offer it include the Claude API, Amazon Bedrock, Claude Platform on AWS, Claude Models on Google Cloud and Microsoft Foundry.

**5. True or false: the Messages API is eligible for zero data retention without qualification.**
False. Standard calls to `/v1/messages` are eligible for zero data retention, but restrictions apply to the group of models that Anthropic calls Covered Models.

**6. What other data-handling status does the Messages API have?**
It is eligible for HIPAA readiness.